**Adding instructions and changing effort at the same point**

A developer may want to give Claude a new instruction and a new effort level at one spot in a conversation. That can put two `system` messages side by side: one with content, and one that is empty apart from `output_config.effort`. In that arrangement the empty message is not exempt, and both have to obey the placement rules for mid-conversation system messages. The condition is part of per-message effort, which is in beta on the Claude API.